Every Monday, Lucia has Claude collect figures from a vendor dashboard. When the dashboard logs her out, her habit has been to consider pasting the username and password straight into the chat so the job can carry on.

Claude has a better channel for this: the secure sign-in form. In the built-in browser of Claude Desktop and in the Claude in Chrome extension, Claude may present this form and ask the user to type their sign-in details into it. That can happen during scheduled tasks, like Lucia's weekly one, and on single sign-on pages. The form's purpose is to keep passwords out of the conversation with Claude, though it does not eliminate every risk. Some organizations don't have it, including those with HIPAA, zero data retention, or customer-managed encryption keys enabled. Tasks started on claude.ai or in the Claude app need Claude Desktop on macOS or Windows for it.